**Tampering risk in client-carried state**

Bypassed authorization checks, corrupted server logic, and altered server behavior are the risks when data that an MCP (Model Context Protocol) server relies on makes a trip through the client. A client that is malicious, or one that has been compromised, may change that data before sending it back. SEP-2322 (Multi Round-Trip Requests, created 2026-02-03, status Final) identifies this security implication and responds by making server-side validation a requirement. The field in question is `requestState`.